**OpenSTAAD MCP Server: multi-instance support**

The OpenSTAAD MCP Server, the Claude marketplace plugin from Bentley Systems Inc. for STAAD.Pro, has multi-instance support. This means that it connects to multiple running STAAD.Pro instances simultaneously and is not limited to a single one. The purpose of these simultaneous connections is to parallelize tasks across models.